`MESSAGE_BATCH_ID` is the environment variable from which Anthropic's Python example for retrying refused Claude batch requests gets the ID of a batch that has ended. The example then resends each refused prompt as a user message to `claude-opus-4-8`, with `max_tokens` at 1024, and prints the `id` of the new batch. The list `retries` holds the rebuilt requests.

```python
batch_id = os.environ["MESSAGE_BATCH_ID"]
# ... build retries from the refused results of batch_id ...
if retries:
    batch = client.messages.batches.create(requests=retries)
    print(batch.id)
```